**Q: Can I stop employees from making their own skills in Claude without breaking the ones we've rolled out?**

Yes. By default, people in a Claude Team or Enterprise organization can create skills in Claude and upload skill files to their personal skills list. To end that, go to Organization settings > Plugins & skills, click the "Policy" tab, and turn off **User-created skills**.

With that setting off, users can neither create skills nor upload skill files. The skills your organization has provisioned and Anthropic's built-in skills remain available, and users can still enable and use them. This is the setting to choose when you want people to work only with skills they didn't author themselves.